`time.sleep` in a stand-in tool controls the timing of an async tools test in Claude Managed Agents (beta). With a `claude-opus-5-6` agent, the wording and order of messages differ between runs, and a 2-second stand-in can finish before the agent answers a follow-up message. A longer sleep in the Python stand-in gives that answer time to come first:

```python
def run_deploy(tool_input: dict[str, object]) -> str:
    time.sleep(60)  # Instead of 2
    if "branch" not in tool_input:
        raise ValueError("branch is required")
    return "Deployed to staging."
```

Run the changed program with a new session.